**Q: If someone has my batch ID, is that enough for them to read the Claude responses in it?**

The ID alone doesn't grant access. A batch created with the Message Batches API is isolated, along with its results, inside the Workspace where it was created. There are two ways in: API requests made in that same Workspace, and users who have permission to view Workspace batches in the Console. A request from another Workspace can't reach it.

Console access can be narrowed further. Downloading batch results in the Console can be disabled for the entire organization or for individual workspaces.